**Harmonic Security and the Claude Compliance API**

Harmonic Security uses Anthropic's Claude Compliance API to govern Claude use across every surface: Desktop, Web, Mobile, Claude Code, and Cowork. It classifies every interaction with proprietary detection models. The results surface sensitive-data exposure, prompt injection, and AI usage and adoption insights broken down by team, department, and location. The Compliance API is available to Claude Enterprise plans and Claude Platform customers, with conversation and session content provided for Claude Enterprise.